On a makerspace's shared workshop chatbot, one member types a question that gets declined. The next member asks about laser-cutter hours, and the maintainer, Ravi, notices the declined question travelling along in that request too.

Ravi's bot stores the conversation and resends it each time. The Model Context Protocol (MCP) client tutorial for TypeScript (TypeScript MCP SDK 2.0.0 or higher, model `claude-haiku-5-5`) solves this by recording the history length before adding the query. When the Messages API response has `stop_reason` equal to `"refusal"`, it cuts the history back, reports what happened and leaves the query loop.

```typescript
const historyLength = this.messages.length;
this.messages.push({ role: "user", content: query });

// inside the loop, after messages.create
if (response.stop_reason === "refusal") {
  this.messages.length = historyLength;
  finalText.push("[The model declined to answer; the query is not kept in history]");
  break;
}
```

`finalText` collects the output for the user. Follow-up questions no longer carry the refused query.